Each month, a controller at a consulting firm charges software expenses back to the people who incurred them. For Claude, she needs to know how many dollars belong to each employee over the month. The call that answers this is Get Per-User Cost, found in the beta organization Analytics API on the Claude platform:

```
GET /v1/organizations/analytics/user_cost_report
```

It provides per-user cost in USD across a date range, so the amounts arrive in currency and are tied to individual users. The controller's developer should note that `user_cost_report` carries the Legacy label. A second per-user report, `user_usage_report`, has a similar name but returns token usage, so it would give her token counts where she needs dollar amounts. That one is marked Legacy as well.